Lower costs, better quality and latency that stayed optimized made up what Sherif Mansour called "a rare trifecta," reached by using Gemini and Claude through Google Cloud. Mansour, Atlassian's Head of AI, also said operational costs were significantly reduced for customers running continuous AI workflows. Anthropic's case study on Atlassian describes the division of labor: complex, long-running work goes to Claude, while the platform for high-volume custom agents was moved to Google's Gemini Flash family, now the default for those general-purpose customer agents.